# Troubleshooting: an agent is missing from List Agents on Amazon Bedrock

**Symptom.** A call to `GET /anthropic/v1/agents`, the List Agents endpoint of Claude Managed Agents (beta) on Amazon Bedrock, succeeds, but an agent that you expected is not in the `data` array.

**Cause 1: the agent is archived.** Archived agents are omitted unless you ask for them, because the boolean query parameter `include_archived` defaults to false. Repeat the request with it turned on:

```
GET /anthropic/v1/agents?include_archived=true
```

If the agent now appears, look at its `archived_at` field. A date-time there tells you when the agent was archived. A null value means the agent is not archived, so one of the other causes applies.

**Cause 2: the agent is on a later page.** Without a `limit` parameter, one response holds at most 20 agents. You can raise `limit`, but no higher than 100. Whatever the page size, inspect `next_page` in the response. A string that begins with `page_` means more results exist, and you fetch them by sending that string back unchanged as the `page` query parameter. The cursor is opaque, so copy it from the response and do not build one yourself. You have seen everything only once `next_page` is null or absent.

**Cause 3: a time filter excludes it.** The optional parameters `created_at[gte]` and `created_at[lte]` narrow the list to agents created at or after, and at or before, a given date-time. Both bounds are inclusive, so an agent created exactly at a boundary is returned. An agent created outside the window is not, and removing both parameters rules this cause out.